Before acting on a call it finds after reconnecting, a Claude Managed Agents client asks two questions. Does the call have a result yet? Does the client's own record show that it started this call? A yes to either means the client does not start it. Two noes mean the call still needs an answer, and the client supplies one. Reconnecting with async tools is covered by guidance of its own. The calls being sorted this way come from the session's event history, returned by `events.list()`.